On the first day of adding Claude to a dental clinic's appointment reminder service, a C# developer imports the message types, then finds that the compiler cannot locate the client class that sends requests. The only directive at the top of the file is `using Anthropic.Models.Messages;`.

In the Anthropic C# SDK for the Claude API, the client sits in the root namespace. `Anthropic` contains `AnthropicClient` together with the top-level options, while `Anthropic.Models.Messages` contains non-beta request and response types such as `MessageCreateParams`. A file that uses the client and also builds non-beta requests imports both:

```csharp
using Anthropic;                  // AnthropicClient, top-level options
using Anthropic.Models.Messages;  // non-beta request/response types
```

With `using Anthropic;` in place, `AnthropicClient` resolves, and the reminder service can make its calls through `client.Messages.*`.